Switching vim mode on or off in Claude Code moved to `/config` → Editor mode on April 4, 2026, when version 2.1.92 dropped the dedicated `/vim` command. The release also dropped `/tag`. Users who want to look at the notes for a particular version got an interactive version picker in 2.1.92, opened with `/release-notes`.